A summary that took 144 input tokens and 276 output tokens can come back with `input_tokens` and `output_tokens` both at 0 on the top level of `usage`. That is what an example `claude-opus-5-6` response shows for on-demand compaction, the Claude API beta that condenses a conversation under the `compact-2026-09-04` header. The two real figures sit one level deeper. To find them, look through `usage.iterations` for the entry marked `"type": "compaction"`.